Town councils post their meeting agendas online, and a local-news startup collects them. Its Java crawler saves each PDF to a scratch folder, uploads it to Claude Platform, then deletes it. The scratch folder keeps filling with leftovers from interrupted runs.

The folder can go. The Anthropic Java SDK uploads from an `InputStream`, and a URL can supply one. Pass the URL's stream to `value(...)` on a `MultipartField` builder, the class that carries file content, along with a filename and a content type:

```java
FileUploadParams params = FileUploadParams.builder()
    .file(
        MultipartField.<InputStream>builder()
            .value(URI.create("https://example.com/path/to/file").toURL().openStream())
            .filename("document.pdf")
            .contentType("application/pdf")
            .build()
    )
    .build();

FileMetadata fileMetadata = client.files().upload(params);
```

Here `URI` is `java.net.URI`. For each agenda, the crawler swaps in the council's address and picks its own name in place of `document.pdf`. The call to `client.files().upload(params)` returns a `FileMetadata`.